**Q: I'm new to this and trying to sketch the screens for a "test your setup" step before a Zoom meeting. What order should things happen in?**

The Zoom plugin for Claude describes a five-step flow in its "Probe SDK Preflight Readiness Gate" use case, which runs Zoom's Probe SDK ahead of join or start:

1. Request media permissions and enumerate the devices.
2. Run targeted diagnostics on the microphone, camera and speaker that were selected.
3. Run a comprehensive network probe and collect the final report.
4. Apply a readiness policy (`allow`, `warn`, `block`) and present next steps.
5. Launch the meeting or session only when the policy permits.

Device checks therefore come before the network probe, and the decision follows both. Launching is the last step and depends on the policy's result.